The `/hookify` command file in Anthropic's hookify plugin for Claude Code offers two sample regex patterns for rules on the `bash` event, the event type that matches Bash tool commands. The first is meant to match dangerous commands:

```
rm\s+-rf|chmod\s+777|dd\s+if=
```

The second is meant to match specific tools:

```
npm\s+install\s+|pip\s+install
```

Both join several alternatives with `|`, so a single rule can cover `rm -rf`, `chmod 777` and `dd if=`, or both npm and pip installs.